**`.credentials.json` and Claude Code's browser sign-in**

`.credentials.json` is the unencrypted file that holds Claude Code's browser sign-in on Linux and Windows when Claude Code signs in to a gateway or Amazon Bedrock proxy with the browser instead of the Entra broker (the operating system's Microsoft sign-in component). The sign-in stays on the developer's computer and includes a refresh token if Entra returns one. Some Windows computers store it in Windows Credential Manager instead of the file.